**Q: I assumed a seat only gets used once someone actually accepts. Why did our free seat count in Claude drop the moment I sent invites?**

That assumption doesn't hold on Claude Team and Enterprise plans. A pending invitation, meaning one that has been sent but not yet accepted, takes up an available seat right away. If you had five open seats and invited three people, only two remain available even before anyone clicks the email.

There is also a time limit to watch. The email invitation is valid for 21 days. Anyone who hasn't accepted by then has an expired invitation, and you need to re-invite them before they can join.